# Post-incident review: a span flood from a Message Batch

**Summary.** In this illustrative incident, a team that uses API tracing on the Claude API overloaded its OpenTelemetry collector, and its script could not disable the telemetry destination, which is the place where the API exports spans.

**Trigger.** The team submitted a very large Message Batch. As the December 10, 2026 release notes stated, the API emits `anthropic.messages.create` spans for a batch's requests when it processes them, and a large batch can send many. The destination was set to Full content, so the spans also carried prompts and replies.

**Why the script failed.** It authenticated with an Admin API key from the Claude Console. On December 9, 2026, Console API keys, Admin API keys included, were limited to viewing and testing telemetry destinations.

**A fix that was rejected.** One engineer blamed the key's organizational reach. When Centralized Management left beta on December 8, 2026, new Admin API keys from claude.ai and the Console began covering one organization. Keys that work across all organizations became available at admin.claude.com, once the parent organization is enrolled and includes a Claude Enterprise organization. Existing keys kept their access, so that change did not affect this older key.

**Actions.**

1. Add, change, disable, or delete destinations in the Console, through an admin sign-in to the `ant` CLI, or with a service account's `org:admin` token.
2. With a sign-in or token, clear the key variable first:

```bash
unset ANTHROPIC_API_KEY
```

3. For batches that need no tracing, send the create request with a `traceparent` header whose sampled flag is off.